If tools are missing when Claude is asked to work on Poptin campaigns, or if it is unclear which MCP (Model Context Protocol) endpoint, account or REST authentication to use, the Email Campaigns - Automations.app plugin has a skill for that situation. It covers both making the Poptin connection and troubleshooting it, including the choice among those options and the diagnosis of absent tools. The skill's name is `connect-poptin-campaigns`.